Drafting emails in an executive's voice is a task one customer handles with a style guide. By that customer's account, Claude can be instructed to build the guide from the executive's prior written communications, and EAs (executive assistants) can then use it to write emails in that voice. The customer added that the team would never have time to set this up by hand. Anthropic quoted this account in its announcement of Claude for Microsoft 365.